**Who is on the hook for getting an MCP SEP's conformance test written? I assumed it was the author.**

The obligation belongs to the sponsor. SEP-2484 (created 2026-03-27) made the sponsor of a Model Context Protocol SEP responsible for ensuring that a conformance scenario gets written, for Standards Track SEPs that change observable protocol behavior.

The reasoning is that the sponsor already shepherds the SEP through review, tracks the reference implementation and manages status transitions. Adding this duty is a small extension of an existing role, and it gives the task a clear owner. Your assumption isn't far off in practice, though: the sponsor has to ensure the test exists, and the SEP author is often best positioned to write it, since doing so surfaces ambiguities in the normative language.